A podcast-research agent built on `claude-haiku-4-5-20251001` resends hours of transcripts and notes on every turn. Its developer wants to upload only what is new, and she wonders whether a newer model offers that ability in a finished, non-beta form.

The feature she is after is message threads on Claude Platform. A message thread keeps a conversation on the server for a short time, so each later Messages API request carries only the new messages and the previous response `id`.

Choosing another model does not change the status. Message threads are in beta on every model that supports them, including `claude-haiku-4-5-20251001`, `claude-haiku-5-5`, `claude-sonnet-5-6`, `claude-opus-5-6` and `claude-fable-5-2`. Her current model is already supported. Whichever one she picks, she adds the `thread` parameter and the beta header `message-threads-2026-08-12` to the request, and treats the feature as beta.